Before anyone at your company confirms that an existing organization is free of protected health information (PHI), look at two arrangements: a Business Associate Agreement (BAA) with Anthropic, and Legacy Zero Data Retention (ZDR). If your company has the pair, that confirmation must not be given for the current organization, either through your account team or in the Verification Portal. The correct route is a new organization, and that is where you use Enterprise Frontier Safeguards (EFS), which approved companies can offer to their customers in beta.